**Briefing for New Contributors to the Zoom Developer Platform Agent Skills**

*Subject.* The Zoom Developer Platform Agent Skills belong to the partner-built Zoom plugin, a Claude plugin for planning, building and debugging Zoom integrations. Its rules for contributors are in `partner-built/zoom-plugin/CONTRIBUTING.md` in the GitHub repository anthropics/knowledge-work-plugins. This briefing covers the license terms, the expected conduct, the channels for questions and the limits on AI-assisted work.

*License.* The guide states: "By contributing, you agree that your contributions will be licensed under the MIT License." The act of contributing is what constitutes the agreement.

*Conduct.* Four expectations make up the code of conduct. Contributors should be respectful and constructive, keep their focus on improving the documentation, credit sources appropriately, and follow Zoom's developer terms of service.

*Questions.* A question about contributing goes into a GitHub issue, and the guide asks people to check existing issues before creating new ones. The Zoom Developer Forum at devforum.zoom.us is the place for Zoom-specific questions, for feedback, and for improvement requests concerning these agent skills.

*AI assistance.* Claude or another AI assistant may help create or improve skills. The guide credits Claude with helping on research, drafting, code examples, cross-referencing and formatting. It lists four other areas that require human review: technical accuracy, real-world gotchas (common mistakes and limitations), business logic and security practices.